**Saving an endpoint comes before enforcing Inference hooks**

Verdicts can't be enforced until Claude Enterprise knows where to send verdict requests. An Inference hooks configuration therefore needs the `https://` address of the organization's AI security server first, entered as the **Endpoint URL** in the **Set up endpoint** dialog box that the **Configure** button brings up. Before that address is saved, the settings page warns that prompts aren't being inspected yet, and the **Enforce verdicts** control remains off, marked with the **Requires endpoint** badge.